The `lesson.json` schema of Anthropic's `k12-lesson-plan-creation` skill lists the block types from which lesson pages are composed: `from_shared`, `paragraph`, `labeled`, `callout`, `h2`/`h3`, `list`, `phase_header`, `cards`, `table`/`data_table`, `fill_table`, `number_line`, `source_card`, `answer_box`, `page_break`, `group` and `columns`. The `callout` block takes one of four kinds, as its schema line shows:

```
{type: callout, kind: special|student-task|teacher-note|student-note, label, text}
```